A team building a recipe assistant wants the agent's answer to appear word by word. Their hand-written code glues every text fragment into one string, and they are unsure how to keep separate blocks of content apart.

Claude Managed Agents (beta, header `managed-agents-2026-04-01`) offers event deltas for this kind of live preview. On a stream that opts in, an `event_start` announces an upcoming `agent.message`, and `event_delta` events then carry text fragments. Every fragment names its content block in `delta.index`, so text has to be appended per block.

The team can drop its own block tracking. Each SDK that supports event deltas ships an accumulator helper that does the `index` bookkeeping, a field spelled `Index` in C# and Go. In Python the helper is `accumulate_managed_agents_event`. The preview remains a display aid, and the buffered `agent.message` that arrives afterward is the authoritative text.